After pointing a self-hosted Claude Managed Agents server at Google Cloud Secret Manager, the developer of a language-tutoring app began clicking through roles in the cloud console, unsure which permissions the server needs to store its agents' credentials.

The release archive already holds the answer. Its `iam/gcp-secret-manager-role.yaml` file carries the commands that grant access in its comments, and running those commands is the grant step. The server authenticates to Google Cloud as it does for inference. The matching block in the settings file is:

```yaml
secret_store:
  type: gcp_secret_manager
  project: my-project        # the project ID, not its number
  prefix: cma-server-prod--
```

Give the server one identity and confine it to that `prefix`, the name prefix reserved for the server's secrets. Once access is granted, `cma-server validate-store` tests it by creating, reading, and deleting a test secret.